**Q: I spotted something called Vertiso Memory while browsing plugins on claude.com. What is it supposed to be?**

Vertiso Memory is a plugin in the Claude marketplace on claude.com. Its listing calls it a portable, user-owned memory layer for AI agents and gives it the tagline "Portable, durable memory for every AI agent you use." The word "portable" refers to memory that follows you across the tools you use, "durable" to facts that last beyond one conversation, and "user-owned" to the maker's statement that your data is yours. These descriptions are the maker's own, as given on the Vertiso Memory marketplace page.